An auction house drafts lot descriptions in bulk, and its watcher refuses to quit until the agent posts a closing turn. Once, the session ended partway through the catalog and the watcher sat there for a turn that was never coming. Claude Managed Agents (beta) signals this case with `session.status_terminated`. A dynamic workflow run (a job the agent starts for work with many pieces) that is ended by the session being archived or terminated produces no ending notice and no agent turn. The loop should therefore leave at once, without looking at its set of open runs or at any stop reason. In Python:

```python
match event.type:
    case "session.status_terminated":
        break
```

TypeScript needs the label placed on its `for await` loop (`loop: for await (const event of stream)`):

```typescript
case "session.status_terminated":
  break loop;
```